`cart_` marks the ID of a code artifact, one form an artifact can take when Claude creates it in a claude.ai chat. Claude Enterprise organizations retrieve code artifacts through List code artifacts in the Claude Compliance API. The endpoint has a limitation: its results don't identify the chat each code artifact came from. The `artifacts` array on chat messages can't fill in that link, because code artifacts are not listed there.